**Saying no and explaining why**

Kofi runs a print shop and uses an agent, written by his nephew in Python, to tidy up order files. When it proposes something he dislikes, he closes the terminal, which ends the whole job. He would prefer to refuse only that step.

His nephew can handle this in the Claude Agent SDK's `can_use_tool` callback, which receives tool calls that nothing earlier in the permission flow has approved or denied. Returning a deny result blocks the tool. The result includes a message explaining why, which Claude sees, and it may then try a different approach.

```python
async def can_use_tool(tool_name, input_data, context):
    approved = await ask_user(f"Allow {tool_name}?")

    if not approved:
        return PermissionResultDeny(message="User rejected this action")
    return PermissionResultAllow(updated_input=input_data)
```

The `ask_user` helper stands in for the application's own prompt UI. In TypeScript, the `canUseTool` callback returns `{ behavior: "deny", message: "User rejected this action" }`.